**Q: A colleague told me that committing `.mcp.json` to the repo is how the whole team ends up with the same MCP servers. True?**

True, and it is the team-sharing tip in the claude-automation-recommender skill from the claude-code-setup plugin: check `.mcp.json` into the repo so the entire team gets the same MCP servers, the external tool integrations used with Claude Code. For debugging, the skill advises using the `--mcp-debug` flag to identify configuration issues. It also lists two prerequisites for Claude to recommend. The GitHub CLI (`gh`) enables native GitHub operations, and the Puppeteer/Playwright CLI is for browser MCP servers.